Kwame has cloned the `anthropics/claude-code` repository to study how project instruction files get loaded, and he wants to run the checks for that part before reading further.

The part is agents-md, a mod that ships inside Claude Code: a plugin whose behaviour lives in a hooks module, here `hooks/register.ts`. Its `tests/` folder runs under `claude plugin test` with the mod's folder as the argument:

```
claude plugin test mods/agents-md
```

The test file is `tests/register.test.ts`, and it covers the default mode, `claude-md-or-agents-md`. In that mode a project with no instruction files of its own gets its `AGENTS.md` files instead. The mod's `instructionFiles` option has three other values, `claude-md`, `claude-md-and-agents-md` and `managed-only`, while the README describes the test file's coverage in terms of the default.